# Three Send Methods in the Zoom Plugin's `CommandHandler`, Compared

The Linux command channel example in the Zoom plugin, found in Anthropic's knowledge-work-plugins repository, gives its C++ `CommandHandler` class three ways to send a custom message through the Zoom Video SDK:

```cpp
bool SendToAll(const std::string& command);
bool SendToUser(IZoomVideoSDKUser* user, const std::string& command);
void SendToAllFromBackground(const std::string& command);
```

| Method | Audience | Calling thread | Return type |
|---|---|---|---|
| `SendToAll` | All participants | GLib main thread only | `bool` |
| `SendToUser` | One user | GLib main thread only | `bool` |
| `SendToAllFromBackground` | All participants | Thread-safe from a background thread | `void` |

The split comes from the SDK's threading rule on Linux. All SDK methods, `getCmdChannel()` and `sendCommand()` among them, have to be invoked on the GLib main thread, and a call from a `std::thread` or another background thread returns error code 2, `ZoomVideoSDKErrors_Internal_Error`. The first two methods call the SDK directly, so they inherit the restriction. The third queues its work onto the GLib main loop.

`SendToAll` and `SendToUser` share one approach to the channel pointer. Each asks `IZoomVideoSDK::getCmdChannel()` for the `IZoomVideoSDKCmdChannel*` when none is stored yet, and returns `false` if it is still null. Both report success only for `ZoomVideoSDKErrors_Success`. `SendToUser` also returns `false` at once when `user` is null.

The rest of the class deals with status and incoming traffic: `IsConnected` returns the connection flag, the SDK delegate forwards events to `OnConnectResult` and `OnCommandReceived`, and `SetMessageHandler` registers a `std::function<void(IZoomVideoSDKUser*, const std::string&)>` callback.